Claude Tag can write a customer reply to an escalation, but it does not send that reply. Each draft waits in the escalation's thread in the team's escalations channel. It stays there until a support agent reviews it and sends it from the team's support tool. Claude handles the drafting, and a person handles the delivery to the customer.